**What login does my customer need for the Verification Portal?**

*I'm writing help text for customers who'll open the enrollment link for their Claude API user profile. Do they need an account beforehand? And if they're already signed in to claude.ai, does that carry over?*

They log in with an Anthropic account. Someone who has no account for the Claude Console or claude.ai creates one at the login step, so nothing has to exist in advance. As for carry-over, the Verification Portal at `portal.anthropic.com` keeps its own login session, separate from both the Claude Console and claude.ai.

A customer who belongs to more than one organization picks which one to link the user profile to. Mention that choice in your help text.